**Why can my sandbox script read a session but not delete a memory store?**

*Same API key, from the organization that runs the session. I'm on Managed Agents with `limited` networking and can't see why the results differ.*

The two operations fall under different rules in Claude Managed Agents (beta). Called from a cloud sandbox with `limited` networking, they behave as follows:

| Call | Key from the session's organization | Key from another organization |
| --- | --- | --- |
| Delete a memory store | Fails | Fails |
| Read a session | Not affected | Fails |

Your read succeeds because the session's organization owns the key. The delete is rejected with either kind of key, so make that Claude API call from outside the sandbox.